HIPAA Business Associate Agreement (BAA) coverage is not currently available for Claude Managed Agents, the beta harness that runs Claude as an autonomous agent. The ineligibility applies to all Managed Agents sub-features. It follows from the product's stateful design, since sessions store conversation history, sandbox state and outputs server-side.